Claude Opus 5.6, the current Opus model, costs $4 per million input tokens and $20 per million output tokens, below the $5 and $25 of the legacy Claude Opus 4.7. Both have a 1M-token context window and 128K max output on the synchronous Messages API. Opus 5.6 has adaptive thinking always on, its effort parameter defaults to `medium` on the Claude API where Opus 4.7 defaults to `high`, and its reliable knowledge cutoff is October 2026.